A travel startup uses Claude to draft itineraries and wants to spend a week tuning its prompt against a fixed eval. The lead developer worries the week could end with nothing provable. Before hill-climbing (running the eval, reading failures, changing something and running again), she can test whether the eval is able to detect a win at all.

Three numbers, taken from the baseline at its actual repetition count, answer that. The noise floor on the target metric is how much a measured difference can move by chance. The headroom is the ceiling minus the baseline score. The third number is the smallest improvement the team would act on. Placed side by side before round 1, they show whether a real gain in itinerary quality could be told apart from noise.